**If I add GitHub's MCP server, do I lose the built-in agent tools?**
*Python SDK, Claude Managed Agents.*

No, both toolsets can sit in the same `tools` list. This Claude Managed Agents (beta) call creates an agent on `claude-opus-5-6` with the built-in agent toolset plus one MCP (Model Context Protocol) server:

```python
agent = client.beta.agents.create(
    name="GitHub Assistant",
    model="claude-opus-5-6",
    mcp_servers=[
        {
            "type": "url",
            "name": "github",
            "url": "https://api.githubcopilot.com/mcp/",
        },
    ],
    tools=[
        {"type": "agent_toolset_20260401"},
        {"type": "mcp_toolset", "mcp_server_name": "github"},
    ],
)
```

`agent_toolset_20260401` is the built-in toolset, and the `mcp_toolset` entry matches the server through the name `github`. The call contains no token, because credentials come from a vault at session creation. On Amazon Bedrock, AgentCore Gateways replace server URLs.